Rosa manages a small property-lettings office and spends much of her day moving between websites by hand: opening one page, reading a detail, switching tabs, clicking through and typing it somewhere else. She wants an assistant that works inside those pages, so that she doesn't have to paste text into a chat window.

Claude in Chrome fits this need. It is an extension for the Chrome browser that lets Claude interact directly with web pages on her behalf. Claude can read a page's content, click, type, and navigate from site to site. Rosa installs the Claude in Chrome extension, points Claude at the page she is working on, and describes the task. Whether Claude asks before visiting a new site, or before clicking buttons such as "send" or "submit," depends on her permission mode, and for those buttons also on her request.